**What exactly is the "connection" in Linked billing a connection between? Me and the person who clicked approve?**

It joins two things, and neither is a person. In Linked billing, the beta Claude Platform OAuth feature, linking creates a connection between the customer's Claude organization and their user profile, the record in your organization that stands for that customer. Someone with the Admin or Billing role in the customer's organization has to approve your app, but ownership of the connection rests with the organization. Suppose Acme's billing lead approves your app and later takes a job elsewhere. The connection between Acme's organization and Acme's user profile stays in place after that departure.